**Writing a cleanup script for Claude message batches**

*I'm automating housekeeping. Can my script just delete every batch ID it finds, whatever state each one is in?*

Check the state first. With the Message Batches API, Claude's asynchronous bulk-processing feature, a batch can be deleted at any time after processing, using this endpoint:

```
DELETE /v1/messages/batches/{batch_id}
```

A batch that is still in progress is the exception: cancel it first, and delete it afterward. Cancellation might not take immediate effect, so have the script poll the batch's status before it moves on to deletion. In practice that gives you two paths. Processed batches go straight to the delete call, ideally once you have saved the results you want, and running batches get canceled before they are deleted.